# The Messages API types in a Rust MCP client

The example Rust client for the Model Context Protocol (MCP), `mcp-client-rust`, calls Anthropic's Messages API directly over `reqwest` and describes the traffic with a few serde types.

```rust
#[derive(Serialize, Clone)]
struct Message {
    role: &'static str,
    content: Vec<Value>,
}

#[derive(Serialize, Clone)]
struct ToolDefinition {
    name: String,
    #[serde(skip_serializing_if = "Option::is_none")]
    description: Option<String>,
    input_schema: Value,
}

#[derive(Serialize)]
struct MessagesRequest<'a> {
    model: &'a str,
    max_tokens: u32,
    messages: &'a [Message],
    tools: &'a [ToolDefinition],
}

#[derive(Deserialize)]
struct MessagesResponse {
    content: Vec<Value>,
}
```

`MessagesRequest` travels outward and carries four fields: the model, the token cap, the conversation and the tools. `MessagesResponse` travels inward and keeps one thing, the list of content blocks.

Each MCP tool is converted into a `ToolDefinition`, the shape in which the Messages API declares a tool. The description is optional, and the serde attribute leaves that key out of the JSON when the value is `None`.

A content block is one piece of a turn. `Message` stores these blocks as untyped `serde_json::Value`s deliberately. The client's model, `claude-haiku-5-5`, may think before it answers, and an assistant turn has to return to the API unchanged on the following request, including any thinking block and its `signature`. Passing the blocks through a narrower Rust type would discard whatever that type fails to model.

Untyped blocks still need to be told apart, so a small helper reads the `type` key:

```rust
fn block_type(block: &Value) -> &str {
    block
        .get("type")
        .and_then(Value::as_str)
        .unwrap_or_default()
}
```

A block without a `type` produces an empty string.